Hana's parts-ordering agent loops through several Claude API calls per job, resending its instructions, the job description and a growing list of lookup results each time. She wants all three layers reused.

Prompt caching with three explicit breakpoints (markers for how much of the prompt to cache) fits: one on the system prompt, one on the first user turn and one on the newest user turn. In this Python pattern, `prompt` is the system prompt text and `history` is the message list, with content held as lists of blocks:

```python
system = [{"type": "text", "text": prompt, "cache_control": {"type": "ephemeral"}}]

messages = list(history)
for k in {0, len(messages) - 1}:
    *before, last = messages[k]["content"]
    messages[k] = {"role": "user", "content": [*before, {**last, "cache_control": {"type": "ephemeral"}}]}
```

The loop copies the history and marks the last content block of the first and newest messages. Each request then sends `system` and `messages` instead of `prompt` and `history`. This uses three of the four breakpoints allowed.